Moving an Idira Secure Workload Access (SWA) workload from a spiffe-helper token file to an in-code token provider can change which SPIFFE ID reaches Anthropic. In the file setup SWA identifies spiffe-helper, whereas with a provider function the workload fetches its JWT-SVID identity token itself, and the two IDs aren't guaranteed to be equal. For Claude API access through Workload Identity Federation, check that the workload's own ID is the one matched by the federation rule.